**Whom do I ask, and do I need to ask at all?**

Membership in a Claude Console organization with existing access changes what you do: sign in to the Claude Console (https://platform.claude.com) and switch over to that organization. Without such a membership, send a request to your Anthropic account team, which is the contact for access. These are the paths to self-hosted Claude Managed Agents, the form of Managed Agents that runs on your own server.